"It's our bucket, so I put our account number in the condition," writes an administrator at an architecture firm. The firm uses a specification-drafting tool that serves Claude on Amazon Bedrock, and it is providing the storage for its retained prompts and responses. The tool's developer has to approve the draft policies.

She should send them back. With Enterprise Frontier Safeguards (EFS), `aws:SourceAccount` takes the AWS account ID of the platform, the company serving Claude. The ID of the end customer, here the architecture firm, is the wrong value even though the firm owns the storage.

The correction goes in two places: the S3 bucket policy and the KMS key policy. Ownership doesn't alter it. If the tool's maker held the bucket and key itself, both policies would still name the platform's account.